Max Junestrand, CEO of Legora, said his legal technology company helps lawyers reduce the workload attached to some specific tasks, enabling them "to review and research with precision, draft smarter, and collaborate seamlessly." Anthropic's customer story on Legora's use of Claude describes this approach as eliminating friction in routine tasks rather than replacing lawyers' judgment. The stated aim is that lawyers can focus on strategy and client advocacy.